`DELETE /v1/organizations/plugins/{plugin_id}/installation_settings/organization` takes away the organization-wide installation setting that an organization-owned plugin holds for itself. It belongs to the Claude Enterprise Plugins API and requires the `write:plugins` scope. Afterward the plugin inherits its marketplace's default installation setting and tracks later changes to that default, and `organization_installation_preference_inherited` is `true`. Settings held by groups are left alone. If the plugin was already inheriting the default, it has no setting to remove and the call returns `404`.